Each time a product manager for a ski-resort concierge app on iOS 27 proposes a feature, the Swift developer tries it by hand to see whether Claude can be reached that way. A rule would save the guesswork.

The app uses Claude for Foundation Models, the beta Swift package that conforms Claude to the `LanguageModel` protocol in Apple's Foundation Models framework. The rule is that Apple's provider protocol sets the boundary. When the protocol can express a Messages API capability, the package surfaces it: `respond(to:)`, streaming, guided generation and tool calling all work through `LanguageModelSession`. When the protocol has no representation for a capability, the package does not offer it; stop sequences and token counting are two such cases. The package is not a general-purpose Messages API client, so work that needs direct Messages API access belongs with one of the Client SDKs in another language.